`ZoomVideoSDKInitParams` is the structure passed to `initialize()` in the Zoom plugin's Video SDK Linux session-join example, found in anthropics/knowledge-work-plugins. The example points it at `https://zoom.us`, turns logging on with the file prefix `bot`, sets all three raw data memory modes to heap, and disables indirect raw data.

```cpp
ZoomVideoSDKInitParams init_params;
init_params.domain = "https://zoom.us";
init_params.enableLog = true;
init_params.logFilePrefix = "bot";
init_params.videoRawDataMemoryMode = ZoomVideoSDKRawDataMemoryModeHeap;
init_params.shareRawDataMemoryMode = ZoomVideoSDKRawDataMemoryModeHeap;
init_params.audioRawDataMemoryMode = ZoomVideoSDKRawDataMemoryModeHeap;
init_params.enableIndirectRawdata = false;
```